The `/review-contract` skill, part of Anthropic's Legal Productivity Plugin for in-house legal teams, sets a handling rule for very long contracts, which it defines as "50+ pages". For a document of that length, Claude is told to offer to focus on the most material sections first and then do a complete review. The instruction frames this as an offer to the user, and the full review still follows the first pass.